**Train/validation split for Agent Skill descriptions**

A train/validation split divides the eval queries used to optimize an Agent Skill's `description` into two groups. The train set, about 60% of the queries, serves to identify failures and guide improvements. The validation set, about 40%, is set aside and used only to check whether those improvements generalize. The split guards against overfitting, which here means a description that works for the specific phrasings tested but fails on new ones, a risk when tuning against every query.